**In the Anthropic Python SDK, is it `request_id` or `_request_id`? I keep seeing both.**

Both spellings are real, and they live on different objects. After a successful call, the response object has `_request_id`, with a leading underscore:

```python
client = anthropic.Anthropic()

message = client.messages.create(
    model="claude-sonnet-5",
    max_tokens=1024,
    messages=[{"role": "user", "content": "Hello, Claude"}],
)
print(f"Request ID: {message._request_id}")
```

When the Claude API returns an error response, the SDK error carries the ID as `request_id`, with no leading underscore. In each case it's the unique identifier from the `request-id` response header, which you give to support when asking about one request. For any other response header, such as `anthropic-organization-id` or `anthropic-workspace-id`, use `with_raw_response`.